An IT administrator at a game studio, Tomasz, wants to stop personal skills and home-made hook scripts in Claude Code. The studio's developers depend on their own agents and MCP servers, though, so he needs those left alone.

A partial lock is possible with the managed setting `strictPluginOnlyCustomization`, which blocks customizations from user and project sources. Its value is either `true`, which locks every surface (each kind of customization), or an array that names only the surfaces to lock. The names to choose from are `"skills"`, `"agents"`, `"hooks"`, and `"mcp"`. Tomasz lists two of them in `managed-settings.json`:

```json
{
  "strictPluginOnlyCustomization": ["skills", "hooks"]
}
```

Skills and hooks are now locked, while agents and MCP servers remain unlocked. The key works only in managed settings.